Spreadsheets with broken macros keep circulating at a bicycle parts wholesaler, so a developer there runs a server that inspects files and rejects bad ones. Shared drives already use it. Uploads that employees make on claude.ai go around it, and the developer wants the same server to rule on those too.

File checks for Inference hooks match this goal. They were announced on December 4, 2026, in beta for Claude Enterprise organizations. With File checks, the organization's own AI security server, here the wholesaler's inspection server, can allow or deny a file that a member uploads on claude.ai. The decision comes before the file is stored.

Coverage is partial: File checks apply to some of the files that members upload. The developer shouldn't tell colleagues that every claude.ai upload passes through the server.